# The four commands of the Claude text editor tool

The text editor tool on the Claude API is an Anthropic-defined tool named `str_replace_based_edit_tool`. It is a client-side tool, so Claude requests a file operation and your application performs it. Each request arrives as a `tool_use` content block whose `input` object has a `command` field, set to one of four values: `view`, `str_replace`, `create` or `insert`. All four also carry a `path`.

| Command | Purpose | Fields besides `command` and `path` |
|---|---|---|
| `view` | Read a file, or list a directory | `view_range` (optional) |
| `str_replace` | Swap one specific string for another | `old_str`, `new_str` |
| `create` | Write a new file | `file_text` |
| `insert` | Add text at a given location | `insert_line`, `insert_text` |

One command reads and three write. With `view`, the path may name a file such as `primes.py` or a directory such as `src/`, and a file can be read whole or as a range of lines.

The writing commands differ in how they decide where text goes. `str_replace` finds its place by content: `old_str` holds the text being replaced and `new_str` holds its substitute, which suits precise edits. `insert` finds its place by position, taking a line number in `insert_line` and the new material in `insert_text`. `create` needs no position, since `path` says where the new file belongs and `file_text` supplies its content.

A directory listing request looks like this:

```json
{
  "type": "tool_use",
  "id": "toolu_02B19r91rw91mr917835mr9",
  "name": "str_replace_based_edit_tool",
  "input": {
    "command": "view",
    "path": "src/"
  }
}
```